**We run a small charity. Is there nonprofit pricing for Claude?**

*I was planning to get a few Pro accounts and hoped there was a charity rate for them.*

Nonprofit pricing exists, but it applies to different plans. Through Claude for Nonprofits, eligible nonprofit organizations can get discounted pricing on the Claude Team and Enterprise plans, which are the plans meant for organizations using Claude with a team. The individual plans (Pro, Max, and Ultra) have no standard discounted pricing. The discount is for eligible organizations, so check Claude for Nonprofits to see whether your charity qualifies, then consider Team or Enterprise instead of separate Pro accounts.